**"No changes" doesn't prove that a federation rule matches your configuration**

A clean plan from the Anthropic Terraform provider can coexist with a federation rule that is active somewhere you didn't declare. When a colleague enables the rule in another workspace outside Terraform, the provider leaves it enabled there and an ordinary plan stays silent. Applying then saves the new workspace list in state, which hides the addition from every later plan. To spot it, look at the rule's `workspace_ids` attribute in a refresh-only plan ahead of that apply:

```bash
terraform plan -refresh-only
```